Priority Tier is not offered for Claude Fable 5.2 (`claude-fable-5-2`), and it is not offered for Claude Fable 5.1 (`claude-fable-5-1`) either. The two models differ in how they are rate limited. Claude Fable 5.1 draws on a pool that it shares with Claude Fable 5. Claude Fable 5.2 stands apart from that pool and has a rate limit of its own.